**Taking a built-in tool away from Claude during plugin tests**

A plugin author testing with `claude plugin eval` in Claude Code sometimes wants Claude to work without a particular built-in tool. The scope decides the mechanism. If one test case should lose the tool, write the tool's name in that case's `disallowed_tools` field. If the whole suite should lose it, pass the name on the command line with `--disallow-tools`. The name has to be the tool's exact name, and the feature is available from Claude Code v2.1.299 onward.